A developer for a debate league draws her own video tiles. Mid-round, the judge who hosts reshuffles the speakers, and her app's layout stays stale. She needs the app to hear about such changes.

The Zoom Meeting SDK reports them through `IMeetingVideoCtrlEvent`, the interface for video callbacks. The Zoom plugin's Windows guide shows three that concern video order. `onHostVideoOrderUpdated` fires when the host changes the order, and this is the one she needs. `onLocalVideoOrderUpdated` fires when the user's personal arrangement changes. `onFollowHostVideoOrderChanged` reports the follow setting: true means now following the host's order, and false means using the local order.

```cpp
class MyVideoEventHandler : public IMeetingVideoCtrlEvent {
public:
    void onHostVideoOrderUpdated(IList<unsigned int>* orderList) override {
        // Reorder video tiles accordingly
    }
    void onLocalVideoOrderUpdated(IList<unsigned int>* localOrderList) override {}
    void onFollowHostVideoOrderChanged(bool bFollow) override {}
    // ... other callback implementations
};
```